**Detailed specs in Claude Code**

A detailed spec is a specific written description of the work you want done, prepared before you hand that work to Claude Code. Its job is to reduce ambiguity. Anthropic's Claude Code team recommends the practice as part of prompting effectively, and the reasoning is direct: the more specific your instructions are, the better the output Claude Code produces.